**Checking or enriching a prompt before Claude sees it**

Suppose you want Claude Code to reject some kinds of prompts, validate what gets submitted, or attach additional context drawn from the prompt or conversation. All of these need code that runs in the gap between submission and Claude's processing. The Claude Code hook event that occupies that gap is `UserPromptSubmit`. Register a hook handler on it, and the handler gets its chance to act on each prompt ahead of the model.